Every Monday, a marketing manager at a bicycle company opens a new chat and explains the same things again: she dislikes bulleted lists, and her team is preparing a launch for the first quarter. She would like to say it once.

Memory, a feature of the Claude apps, handles this. As Anthropic described it on November 20, 2025, Claude uses memory to keep track of a user's preferences, projects and working style, so that context carries forward across conversations. The reason given was that a good thinking partner doesn't make a person start from scratch every time. The method is to tell Claude directly. Anthropic's own examples match her case: if a user says they prefer prose over bullet points, or that they are planning a Q1 launch, Claude will remember.